**Q: One file in our data room is unreadable. I believe the corporate-legal `/tabular-review` skill still lists it rather than dropping it. Is that accurate?**

It is. The `/tabular-review` skill from the anthropics/claude-for-legal repository states that it does not silently skip documents. Every document the user pointed at gets a row, and one that couldn't be read gets a row of `needs_review`, the state that hands the call to a human, together with a note. The skill names other limits in the same spirit. It does not replace reading the documents; it tells the reviewer where to look. Nor does it pass off a paraphrase as a quote, since it regards the evidence trail as the whole point.